Where should a failed attempt go? The developer of a wine-pairing app on the Claude API currently appends everything to one log, then filters out rows with blank answers by hand before computing an average.

An eval runner, the program that executes the test cases, does this sorting itself by writing two files. Attempts that produced scorable output go to `results.jsonl`. Attempts that never did go to a sidecar file, `errors.jsonl`, and stay out of the results entirely.

Every entry in `errors.jsonl` is tagged with a failure class:

- harness/serving error
- timeout
- served-model mismatch, where the model that answered is not the one requested

A pairing suggestion that is merely bad belongs in `results.jsonl` and gets graded. A request that timed out with nothing to grade belongs in `errors.jsonl`, classed as a timeout.